**Self-check quiz: handling Claude refusals in application code**

Cover the answers and try each question first.

**1. A call to `client.messages.create` in the Claude Python SDK returns `response`. Which expression shows that the model declined?**
`response.stop_reason == "refusal"`. A request declined this way can usually be answered by another model, which is why a retry is worth attempting.

**2. A colleague says that writing your own retry makes sense only when the model lacks server-side fallback. What did they leave out?**
Custom logic. A developer who needs their own rules around the retry also writes it by hand. Those are the two reasons: custom logic, or a model with no server-side fallback.

**3. An app spots a refusal and gets an answer from a second model. Is the job finished?**
No. The sequence has three parts: detecting the refusal, sending the request to a second model, and keeping the conversation there. The app still has to direct later turns to the model that answered.

**4. A team uses `claude-mythos-5-1`, and another uses `claude-fable-5`. Is retrying a refused request on another model supported for them?**
Yes, for both. The supported Claude Mythos models are `claude-mythos-5`, `claude-mythos-5-1` and `claude-mythos-5-2`. The supported Claude Fable models are `claude-fable-5`, `claude-fable-5-1` and `claude-fable-5-2`.

**5. Is the technique in beta on Microsoft Foundry?**
No, its status there is stable. The same holds for the other listed platforms: Claude Platform on AWS, Amazon Bedrock, Amazon Bedrock (bedrock-runtime), Claude Models on Google Cloud in both its Anthropic managed and Google managed forms, and the Claude API.